**Connect to SSH hosts for custom roles**

**Connect to SSH hosts** is the role option that an admin turns on for roles that need SSH with Claude Science in Claude. It matters for organizations that use custom roles and had the standalone Claude Science app turned on. In that case the admin must enable **Connect to SSH hosts** on every role that needs SSH, and this includes roles that never had the standalone app.